For a weather alert service written in Rust, the plan is to let Claude query a forecasting partner's Model Context Protocol (MCP) server, which is hosted at a URL. The developer has been hunting for a function that converts MCP tools into Claude API tools and can't find one.

None exists: the Anthropic Rust SDK has no client-side MCP helpers, the conversion functions that other SDKs such as Python's and TypeScript's provide. The way to use a remote server's tools from Rust is the `mcp_servers` API parameter, the MCP connector (beta, header `mcp-client-2026-11-21`), which connects from the Messages API with no separate MCP client. The request names the server and adds a matching toolset:

```json
{
  "mcp_servers": [
    {
      "type": "url",
      "url": "https://mcp.example1.com/sse",
      "name": "mcp-server-1",
      "authorization_token": "TOKEN1"
    }
  ],
  "tools": [
    { "type": "mcp_toolset", "mcp_server_name": "mcp-server-1" }
  ]
}
```